**Weird one: as soon as I add `--profile` to my `ant` commands, they skip the proxy I set in `ANTHROPIC_BASE_URL`. Bug?**

That's intended behavior in `ant`, the Claude Platform CLI. `--profile` selects a named profile for the command. When it is present, requests ignore `ANTHROPIC_BASE_URL`. They also ignore any `Authorization` or `X-Api-Key` line in `ANTHROPIC_CUSTOM_HEADERS`, the environment variable that adds custom HTTP headers. The exception is when you pipe a key or token to the command.

To route a profile's traffic through a proxy or gateway, name it with the `--base-url` flag, which overrides the API base URL, or set `base_url` in the profile itself.